**Troubleshooting: retrieving session outputs with the Files API in Claude Managed Agents**

These entries cover two mix-ups that occur when collecting files that an agent wrote to `/mnt/session/outputs/`. SDK calls are shown in TypeScript-style syntax on `client.beta.files`.

**Symptom: List returns files that have nothing to do with the session.**

*Cause.* The request had no `scope_id`. An unfiltered List returns all files uploaded to the account.

*Fix.* Add the filter, which restricts the results to files written to `/mnt/session/outputs/` by that session. Over HTTP, send `GET /v1/files?scope_id=...`. In the SDK, include the `managed-agents-2026-04-01` beta in the same call:

```ts
client.beta.files.list({ scope_id, betas: ["managed-agents-2026-04-01"] })
```

**Symptom: a request for a file gives information about it and not its content.**

*Cause.* The request went to `GET /v1/files/{id}`. That path is the Get Metadata operation, which the SDK exposes as `client.beta.files.retrieveMetadata(id)`.

*Fix.* Use the Download operation, whose path ends in `/content`: `GET /v1/files/{id}/content`. The SDK method is `download`:

```ts
const response = await client.beta.files.download(id);
```

The call returns a `Response`, so the code that follows should treat the result as a response object from which the file's content is read.

As a quick check on any failing retrieval, compare the path with the intent. A `scope_id` query on `/v1/files` finds a session's outputs, `/v1/files/{id}` under `GET` describes one file, and `/v1/files/{id}/content` delivers it.